**Q: If a cash flow snapshot shows a positive 30-day net, payroll is covered, correct?**

Not necessarily, because timing inside the window matters. The worked example of the cash-flow-snapshot skill in Anthropic's Small Business plugin shows this with sample data. The 0–30 day window has USD 22,600 of expected inflows and USD 22,000 of outflows, for a net of +USD 600. Payroll of USD 22,000 hits April 15, however, while the two customer payments are not expected until April 28–29. Low-band inflows through April 14, the low end of the forecast, are USD 0. The skill therefore flags a shortfall risk of up to USD 22,000, the entire payroll, even though the window's expected net is slightly positive.